Kenji is halfway through a large refactor and wants to know how much of his company allowance is left before he starts another long session. Until now he has had to ask his administrator.

His company routes Claude Code through a Claude apps gateway and has set him a spend limit, so he can look it up himself. Running `/usage` in Claude Code shows a **Spend limit** bar with the percentage of his cap that he has used and when it resets. For a constant view, he can use his status line script: Claude Code passes the script a `rate_limits.spend_limit` object in its input.

The version requirements differ by side. Kenji's machine needs Claude Code v2.1.251 or later, while the gateway server needs v2.1.225 or later.